`permission_error`, returned with status 403, is how a forgotten address can show up in your applications after you enable IP allowlisting (beta), which rejects covered requests from unlisted IP addresses. Monitor for it across your traffic, and include jobs that run only daily or weekly. Whenever an address turns out to be missing, add it to the list. A Claude Enterprise organization has one more check to make: ask users on each network to confirm that they can still open Claude.